Claude account deletion is available in three places: on the web at claude.ai, in Claude for iOS, and in Claude for Android. Wherever it is done, the deletion is permanent. One exception applies: in some scenarios the user has to contact Anthropic's support team to delete the account, and when that is the case, it is noted in the user's account settings.